A technical writer in Lisbon uses add-ons from three colleagues, each of which asks a model for short summaries. He wants every one of those requests to ask for European Portuguese, without editing his colleagues' code and without spoiling their reuse of long cached instructions.

A Claude Code mod can do this with a hook on the `model.complete` event, which lets it change other mods' model requests. The hook calls `next` with a copy of the event that has a new `prompt` or `system`. For a request with a text `prompt` and no `tools` or `from` option, `e.prompt` is a string, so he can extend it:

```javascript
const NOTE = '\nReply in European Portuguese.'

on('model.complete', async ($, e, next) => {
  return next({ ...e, prompt: e.prompt + NOTE })
})
```

The added text goes at the end to keep the caller's cache breakpoints, the markers that end the cached start of a request. If a mod rewrites the start of the text, Claude Code sends it without breakpoints.